**My exported plugin folder is cleaned up. Can I keep it in a private repo and submit from there, or just upload the zip somewhere?**

Use a public GitHub repository. For a plugin made with **Create with Claude** in claude.ai or the Claude desktop app, the final step toward a listing in Anthropic's directory is pushing the plugin folder to a GitHub repository that is public. The directory reads plugins from a GitHub repository, so the zip that Claude gave you is just how you get the folder to push.

Once the folder is there, follow the standard plugin submission process, described in Anthropic's "Submit a plugin" guide. Do this after you've checked the manifest, `plugin.json`, and the README.